"Move the itinerary planner to Opus 5" is all the ticket says, and the backend developer at a tour operator is unsure what to type. The product manager might mean the model with exactly that name or the newest one whose number begins with 5.

The ambiguity is real, because the Claude API has three Active models in the Claude Opus 5 series, each with its own alias (the model ID sent in requests):

| Model | Alias |
|---|---|
| Claude Opus 5.6 | `claude-opus-5-6` |
| Claude Opus 5.5 | `claude-opus-5-5` |
| Claude Opus 5 | `claude-opus-5` |

The alias `claude-opus-5` names Claude Opus 5 itself, so getting version 5.6 takes `claude-opus-5-6`. All three have a 1M-token context window and a 128K-token max output, which means prompt length will not settle the choice. After asking, the developer can check the pick in Python with `client.models.retrieve("claude-opus-5-6").display_name`.